**A colleague told me the Clerq MCP searches patents from lots of jurisdictions, well beyond a single patent office. Is that right, and how large is the collection?**

Your colleague is right, going by the Clerq MCP listing in the Claude marketplace. The listing states that Clerq's patent corpus, meaning its collection of patents, "covers over 169M patents across over 60 patent jurisdictions." Both numbers are given as lower bounds: more than 169 million patents and more than 60 jurisdictions. They are the listing's own figures for Clerq's coverage. The Clerq MCP is the plugin that gives large language models access to Clerq's proprietary semantic patent search engine and retrieval capabilities.